"Which of these do I use for the wholesale order workbook?" asks a new developer at a coffee roastery, looking at two instruction bundles for Claude. One is summarized as "Processes data" and the other as "Does stuff with files." Nobody can answer without opening both.

Claude relies on those same summaries. Each bundle is an Agent Skill, and the summary is the `description` field that Claude uses to select a Skill. `Processes data` and `Does stuff with files` are both too vague for that job. An effective description for an Excel Analysis Skill names concrete actions and trigger terms:

```yaml
description: Analyze Excel spreadsheets, create pivot tables, generate charts. Use when analyzing Excel files, spreadsheets, tabular data, or .xlsx files.
```

The roastery puts this text in the `SKILL.md` frontmatter of its workbook Skill, then rewrites the other Skill's description to state its own actions and triggers.